A market-trends prompt needs a slot for the industry or domain under study, and Anthropic's research-agent demo marks that slot with the `$ARGUMENTS` placeholder in the opening line of the prompt:

```markdown
Research current market trends in: $ARGUMENTS
```

Above that line sit two frontmatter fields, the settings at the top of the file, one describing the command and one hinting at its argument:

```yaml
description: Research current market trends in a specific industry or domain
argument-hint: "<industry or domain>"
```

Both pieces come from `market-trends.md`, the slash command file for `/market-trends` in the repository anthropics/claude-agent-sdk-demos.